**Comparing the Three Tool Groups in the Gainsight (Customer Communities) Plugin**

The Claude marketplace listing for Gainsight (Customer Communities), also called the Gainsight Community MCP, names 13 tools. Each tool name begins with one of three prefixes, so the set can be sorted into an admin group of four, an analytics group of six and a search group of three.

| Admin (4) | Analytics (6) | Search (3) |
|---|---|---|
| `admin_community_structure` | `analytics_audience` | `search_analytics` |
| `admin_moderation_overview` | `analytics_community_health` | `search_discussions` |
| `admin_recognition_overview` | `analytics_content_performance` | `search_unified` |
| `admin_user_overview` | `analytics_individual_user_profile` | |
| | `analytics_product_ideas` | |
| | `analytics_user_trends` | |

Several naming patterns help in telling the groups apart. Among the admin tools, three end in `_overview`: the ones named for moderation, recognition and users. The fourth, `admin_community_structure`, is the only admin tool without that ending.

The word "user" appears in two groups. The admin group has `admin_user_overview`, while the analytics group has both `analytics_individual_user_profile` and `analytics_user_trends`. The word "community" is also shared, appearing in `admin_community_structure` and in `analytics_community_health`.

One name can be misfiled at a glance. Although `search_analytics` contains the word "analytics", its prefix places it among the search tools, together with `search_discussions` and `search_unified`. It is not one of the six tools that start with `analytics_`.

Added together, four admin tools, six analytics tools and three search tools account for all 13 entries that the plugin lists.